`recalc.py` is the formula recalculation script supplied by the xlsx skill in the excel-demo of anthropics/claude-agent-sdk-demos. It exists because openpyxl, the Python library that the skill uses for formulas and formatting, preserves formulas but does not evaluate them. The script takes the Excel file as its first argument and an optional timeout in seconds as its second:

```bash
python recalc.py <excel_file> [timeout_seconds]
```

The skill's example recalculates `output.xlsx` with a timeout of 30 seconds:

```bash
python recalc.py output.xlsx 30
```